**Why can't Argo CD manage the setup token's Secret along with the rest of my Claude Enterprise MCP tunnel manifests?**

The order of operations prevents it. The setup component, which uses an Owner's setup token to add the certificate authority (CA) to the tunnel, runs before Argo CD applies the Application's manifests. A Secret defined there wouldn't be applied in time. Leave it out of the manifests and create `tunnel-setup` with `kubectl` ahead of the sync.

A second Secret stays out for a different reason. With the **Your own CA** option, keep `tunnel-ca` outside the manifests so that a prune can't remove it. Create it from the directory that holds the CA files:

```bash
kubectl -n mcp-tunnel create secret generic tunnel-ca \
  --from-file=ca.crt --from-file=ca.key
```